**Q: Our customer's reviewers opened a transcript from their own EFS bucket and couldn't find the support ticket text that our app inserted at the top of the system prompt. Bug?**

That's the expected behavior. With Enterprise Frontier Safeguards (EFS) on Amazon Bedrock, an end customer who holds their own S3 bucket and KMS key receives transcripts without the platform's system prompt and tool definitions. Since the ticket text was part of the system prompt, it was left out along with the rest of it.

The fix is in your app: stop putting content from that customer's users in the system prompt. An end customer who holds the bucket and key also reviews Safety Cases, and their reviewers won't see anything placed there.